A home brewer who writes Rust wants a small program that asks Claude why a batch of cider stalled mid-fermentation. She has an empty folder and isn't sure which packages to pull in before writing any code.

The Claude API has an Anthropic SDK for Rust, published as the `anthropic` crate. A first project needs two dependencies: that crate, and `tokio`, the async runtime, because the SDK's Messages request is awaited. Cargo sets up all of it:

```bash
cargo new claude-quickstart && cd claude-quickstart
cargo add anthropic
cargo add tokio --features macros,rt-multi-thread
```

The first line creates the project and moves into it. The second adds the Anthropic SDK. The third adds Tokio with the `macros` and `rt-multi-thread` features switched on. She then replaces the contents of `src/main.rs` with her request to Claude and starts it with `cargo run`.